**Retrieve a Credential (Claude API, beta)**

Retrieve a Credential is a beta endpoint of the Claude API that fetches one credential stored in a vault. It uses the HTTP method GET, and its path names both the vault and the credential:

```
GET /v1/vaults/{vault_id}/credentials/{credential_id}
```

Each call targets a single credential. The response is a `BetaManagedAgentsCredential` object, and sensitive fields never appear in it.